Amazon Bedrock's request payload limit is 20 MB. For Claude calls on the `bedrock-runtime` endpoint, this cap on request size exists alongside the model's token limit, its context window. The two are different measures, so a request carrying large documents or many images might hit 20 MB while it still has tokens to spare. Check the size of such requests as well as their token count.